**Adobe Workfront in the Claude marketplace**

Adobe Workfront is one of the plugins listed in the Claude marketplace on claude.com. Its listing carries the tagline "Manage planning, projects, tasks, and approvals" and an "Add to Claude" link. With the plugin, a user can search, summarize, create and update five kinds of Workfront items directly from Claude: projects, tasks, workspaces, planning records and approvals.

The listing presents the plugin as a way to make Adobe Workfront a native part of the user's AI workflow. It calls the result "an AI-powered work management agent" and says that this agent helps users stay on top of deadlines, surface risks and move work forward faster. These three benefits are the listing's own claims about the plugin.

Below the description, the listing names the plugin's tools, which are the named operations that it makes available in Claude. There are 24 of them, and the prefix of each name sorts it into one of two groups. Twenty names begin with `approvals_`, and four begin with `planning_`.

The smaller group is about workspaces, and every name in it contains that word:

- `planning_get_workspace`
- `planning_get_workspace_list`
- `planning_create_workspace`
- `planning_create_workspace_from_template`

Two of these four names use the verb "get", one for a single workspace and one for a list of workspaces. The other two use the verb "create", and the second of them adds that the workspace comes from a template.